The owner of a Claude-powered invoice extraction service receives one large diff after a tuning effort. She likes some edits, doubts others, and can't tell which are safe to drop.

The final report of an eval hill-climb (the `/claude-api hillclimb` loop of running a fixed eval, changing code and rerunning) solves this by listing every change applied to the codebase right now. Each entry carries its one-sentence "why", taken from the round's `change.md` file, plus one of two tags:

- `[REQUIRED]` marks a fix for something broken, such as a parameter that errors on the target model.
- `[TUNE]` marks a judgment call that improved the score but that the owner could reasonably decline.

With those tags she can accept the diff selectively, keeping the `[REQUIRED]` fixes and weighing each `[TUNE]` edit, such as a reworded instruction about line items, on its own merits.